The `org:admin` scope on an access token doesn't by itself guarantee access to organization webhook management, a Claude API beta. When the token is scoped to a workspace other than your organization's default workspace, it can't make any of the management requests. Any other `org:admin` token is limited by the account's organization role: `developer` or `admin` to list or get endpoints, and `admin` to change them. Personal keys and service account keys follow the same role rule and must be scoped to the organization.